A QA tester at a utility company is writing test cases for the Zoom chat bot in the customer portal. He needs to check what happens when a conversation begins, when it finishes, and what the page must tidy up afterwards.

The last two steps of the Zoom Virtual Agent lifecycle in the `build-zoom-virtual-agent` skill cover this. The skill belongs to the partner-built Zoom plugin for Claude in `anthropics/knowledge-work-plugins`.

Step five handles the conversation lifecycle through `engagement_started` and `engagement_ended`, alongside UI state, meaning what the interface shows at each point. Step six ends the chat with `endChat` and then cleans up listeners.

That gives the tester three checks: the interface state is handled at `engagement_started` and at `engagement_ended`, the chat is closed with `endChat`, and listeners are cleaned up once it has ended.